**`fallback` block and the shared `assistant` message**

The `fallback` block is the first block in the response when another model takes over a refused turn through Resumable Messages (Claude API, beta). The client doesn't create a separate message for that response. It adds the response's `content` to the `assistant` message that already holds the turn's earlier blocks. Any block that was incomplete at the moment of refusal is never shown to the new model, so the application should remove it from its display.